**We want to clear out the Claude Code managed settings for one of our RBAC Groups. Which call does that, and does it change anything besides the settings themselves?**

Use the Delete RBAC Group Claude Code Managed Settings endpoint of the beta Claude API. It is a `DELETE` request on the group's path, where `{rbac_group_id}` is the ID of the group:

```
DELETE /v1/organizations/claude_code/managed_settings/rbac_groups/{rbac_group_id}
```

And yes, it changes one more thing. The call has two effects: it deletes the RBAC Group's Claude Code managed settings, and it also removes that group from `rbac_group_order`. Expect the group to be gone from `rbac_group_order` once the deletion goes through.